A clinic manager is wary of software that produces lists of flagged patients. Her physicians will ignore anything outside their normal routine, and they won't act on a flag they can't check against the record.

Qualified Health's platform, described in Anthropic's case study with the University of Texas System, addresses both concerns. Patients who meet its guideline-based criteria are surfaced directly into clinicians' existing workflows for review. Each one arrives with generated supporting documentation that traces every finding back to source data, meaning the underlying records such as notes, laboratory results and imaging. The case study says this approach shortens the path from identification to treatment while preserving clinician oversight. It adds that health systems can then deliver evidence-based care more consistently and at a scale that was previously infeasible. The platform was built with Claude Sonnet 4.5.